**Q: How does a company get listed in the Claude Marketplace?**

Companies that build tools, products or services for Claude customers can be listed through one of three paths, and Anthropic's September 23, 2026 announcement tells them to pick the one that fits what they offer.

1. A company building for teams that use Claude creates a connector or plugin, using the Model Context Protocol (MCP) and Agent Skills.
2. A company selling a Claude-powered agent or product applies to list it on the marketplace.
3. A firm offering consulting or systems integration joins the Claude Partner Network.

Each path leads to one of the Claude Marketplace's three categories: plugins and connectors, agents and products, or service partners.